**Q: Something went wrong early in a very long Claude Code session, and the context has been compacted since then. I assume a `/feedback` report is pointless now because that part won't be in it?**

It's worth sending. Claude Code 2.1.149, released on May 22, 2026, improved `/feedback` reports so that they include the conversation that happened before context compaction. The goal of the change was to make issues from earlier in long sessions easier to triage.

On that version or later, the exchange where your problem occurred is part of the report even though a compaction came after it. Run `/feedback` from the same session, and check `claude --version` if you aren't sure which version you have.